A site reliability engineer connects the same MCP server to Claude Code on two accounts. With his personal Max login, the skills that the server supplies are available. With his employer's Enterprise login they aren't, so he has been copying them over by hand.

The feature that he's missing is Skills from MCP servers. It is available on the Pro, Max, and Ultra plans, and it is Admin-enabled on Team and Enterprise. Admin-enabled means that the feature is off until an organization admin turns it on, so the fix is a request to his admin instead of more copying.

Claude Code Channels follows the same rule: available on Pro, Max, and Ultra, and Admin-enabled on Team and Enterprise. These plan rules hold when he signs in with a claude.ai account.